Sealed Safety Data belonging to a platform's Enterprise Frontier Safeguards (EFS) customers has no Access Transparency records on Claude Platform. The reason is that Claude Platform currently produces no Access Transparency record for safety data in a bucket. A platform reads Access Transparency records in its Compliance API Activity Feed, and it won't find entries for this data there.